**Comparison: reviewing an agreement with AI terms and one without**

The vendor-ai-review skill in Anthropic's claude-for-legal repository (ai-governance-legal plugin) instructs Claude differently depending on whether a vendor's agreement says anything about AI.

**When AI terms exist.** Claude's task is to pull out what the contract really provides for each core term and compare it with the team's standard position, acceptable fallback and automatic no. These are found under `## Vendor AI governance` in `~/.claude/plugins/config/claude-for-legal/ai-governance-legal/CLAUDE.md`. The team's playbook sets the defaults, not the skill.

**When none exist.** Claude reports that the vendor supplies an AI-powered service under general service terms. The prescribed wording says this "means we have no contractual protection on the highest-risk AI governance items (training, liability, model changes)." The rating is 🔴, the most severe of four, for any Elevated or High tier use case.

The table shows what is examined when clauses are present, and marks the three items named as unprotected when they are absent.

| Term | Questions asked of the clause | Named as unprotected if no AI terms |
|---|---|---|
| Training | Are inputs used to train, fine-tune or improve models? Is there an explicit opt-out or prohibition? Is the default opt-in or opt-out? | Yes |
| Liability for outputs | Does the vendor accept liability for harmful, incorrect or infringing outputs? What are the cap structure and carve-outs? | Yes |
| Model changes | Must the vendor give notice of material changes? Can a version be pinned? | Yes |
| Confidentiality of inputs | Are prompts, documents and data confidential? Could vendor staff read them under "quality review" or human-review carveouts? | Not named |
| Output ownership / IP | Who owns generated content? Is there a license-back to the vendor or an IP indemnity? | Not named |